**I set a fallback model list for Claude Fable 5.2 in Java. Do I have to type the beta header string by hand somewhere too?**

You need the header, but the Claude Java SDK has a constant for it. On the beta `MessageCreateParams.builder()` from `com.anthropic.models.beta.messages`, call `.addBeta(AnthropicBeta.SERVER_SIDE_FALLBACK_2026_07_01)`. It pairs with either way of setting server-side refusal fallbacks, the opt-in beta feature that applies when a `claude-fable-5-2` request is refused.

```java
// choose the models yourself
.fallbacksOfFallbackParams(List.of(
    BetaFallbackParam.builder().model(Model.CLAUDE_OPUS_4_8).build()))
.addBeta(AnthropicBeta.SERVER_SIDE_FALLBACK_2026_07_01)

// or use the default
.fallbacksDefault()
.addBeta(AnthropicBeta.SERVER_SIDE_FALLBACK_2026_07_01)
```

The first form names Claude Opus 4.8 as the fallback, while `.fallbacksDefault()` takes no model list. `AnthropicBeta` lives in `com.anthropic.models.beta`, and the request is sent through `client.beta().messages()`.